# How to configure a Vite React app for the Zoom Meeting SDK on the web

These steps follow `zoom-meeting-sdk-web`, the Zoom Meeting SDK Web skill in the partner-built Zoom plugin for Claude, published in Anthropic's knowledge-work-plugins repository. The skill states that its documentation is based on Zoom Web Meeting SDK v3.11+.

**1. Set up a signature backend.** The browser joins a meeting with a Meeting SDK signature that it fetches from a server. The skill lists the GitHub repository `zoom/meetingsdk-auth-endpoint-sample` as a signature generation backend.

**2. Create `.env.local`.** The file holds two variables: the URL of the auth server and the SDK key. The skill's template puts the auth server on port 4000.

```bash
# .env.local
VITE_AUTH_ENDPOINT=http://YOUR_AUTH_SERVER_HOST:4000
VITE_SDK_KEY=your_sdk_key
```

**3. Read the values in code.** Both are available through `import.meta.env`.

```tsx
const authEndpoint = import.meta.env.VITE_AUTH_ENDPOINT;
const sdkKey = import.meta.env.VITE_SDK_KEY;
```

**4. Compare your app with a sample.** For this stack the closest match is `zoom/meetingsdk-react-sample`, which the skill describes as React integration with TypeScript and Vite. The SDK offers two integration options, Client View (a full-page meeting) and Component View (an embeddable one), and `zoom/meetingsdk-web-sample` holds Zoom's official samples for both.

**5. Find the SDK source if you need it.** According to the skill, `zoom/meetingsdk-web` contains the SDK source together with `helper.html`.